**I assumed the Brave (AppleScript) extension only lets Claude shuffle tabs and open links, with no way to see what's on a page. Is that all it does?**

It does more than that. Alongside its tab and navigation tools, the Brave (AppleScript) extension for Claude includes two others. `get_page_content` is for reading page content in Brave Browser, so Claude can get at what a page contains. `execute_javascript` is for running JavaScript in the browser. The extension's listing in the Claude marketplace on claude.com names page content reading and browser automation among the things it enables, next to tab management and navigation, and these two tools complete its set of ten.